# Acceptance tests for a desktop automation agent on Claude Fable 5.2

The agent under test calls the Messages API on the Claude API, operates a desktop through computer use, consults a second model through the advisor tool (beta), and can fall back to Claude Fable 5.1. It is moving from `claude-fable-5-1` to `claude-fable-5-2`.

**Test 1: computer use declaration.** Given a request to Claude Fable 5.2, the `tools` array holds this entry, with no `name` or display dimensions, and the old computer use beta header is gone:

```json
{"type": "computer_toolset_20260801"}
```

The agent loop has been updated for the toolset. As a negative case, an entry of type `computer_20251124` returns a 400 error. That result holds for Claude Fable 5.2 and Claude Mythos 5.2 everywhere but Amazon Bedrock, where the earlier tool still works.

**Test 2: advisor pairing.** Given a Claude Fable 5.2 executor (the model that performs the task), the advisor's `model` is `claude-fable-5-2` or `claude-mythos-5-2`. As a negative case, a Claude Fable 5.1 or Claude Mythos 5.1 advisor produces a 400 error. A Claude Mythos 5.2 executor follows the same rule.

**Test 3: history fidelity.** Across a ten-turn session, each request contains every earlier `thinking` block exactly as received, and no empty block is missing.

**Test 4: fallback.** When the router hands the session to Claude Fable 5.1, the request succeeds and Claude Fable 5.1 proceeds without Claude Fable 5.2's thinking blocks, which it can't read. The test must not expect the earlier reasoning to carry over.

**Release gate: capacity.** Before production traffic moves, a reviewer compares expected load with the Claude Fable 5.2 rate limit. That limit is its own, distinct from the one shared by Claude Fable 5.1 and Claude Fable 5.